A tool definition in the Claude Cookbook tutorial on Programmatic Tool Calling (PTC), published November 24, 2025, is an object with four fields: `name`, `description`, `input_schema` and `input_examples`. The `input_schema` has `"type": "object"`, `properties` and a `required` list. Definitions are passed to the Messages API of the Claude API. This Python example shortens the description:

```python
{
    "name": "get_custom_budget",
    "description": "Get the custom quarterly travel budget for a specific employee.",
    "input_schema": {
        "type": "object",
        "properties": {
            "user_id": {
                "type": "string",
                "description": "The unique employee identifier",
            }
        },
        "required": ["user_id"],
    },
    "input_examples": [{"user_id": "ENG001"}],
}
```